Four engineers at a parking app operate the system that sets garage rates, and they want Claude to use its credential in their Slack channel. A developer has copied the channel's ID from Slack into a script.

That ID is the wrong one. The credential sits in a Claude Tag Bundle, a named set of access, and attaching it needs the channel's `slch_` ID from the Claude Tag API, which isn't Slack's own ID. In Python:

```python
import anthropic

client = anthropic.Anthropic()

target = client.beta.organization.claude_tag.bundles.targets.create(
    "capp_011CZkZjLP1cWxj5EtMmdgbq",
    target={
        "type": "slack_channel",
        "slack_channel_id": "slch_011CZkZmRt4vNq8sHbYw2KdX",
    },
)
```

A channel's members can use its Bundles through Claude, so a sensitive Bundle like this one should be attached only to a private channel. The channel must already be set up in Claude Tag, and the key needs `write:claude_tag`. The API is in beta, for Claude Enterprise organizations only.